**Two Markdown files, same layout: do they mean the same thing?**

*In our Managed Agents repo, `agents/summarizer.md` and `deployments/nightly.md` both have frontmatter on top and prose underneath. I was about to copy the text from one into the other.*

Hold off, because `ant apply` (Anthropic CLI, 2.18.0 or later) reads the two differently.

In `agents/summarizer.md`, the YAML frontmatter is the agent config and the Markdown body is the agent's system prompt, for example "You are a helpful assistant that writes concise summaries."

In `deployments/nightly.md`, the frontmatter is the deployment create body and the Markdown body is the message that starts each run.

Standing instructions therefore go in the agent file's body, while the request that opens every run goes in the deployment file's body.